**Q: We've used Claude Code with server-managed settings for a while and never saw a load warning until we updated. Did the update break the fetch?**

Not necessarily, because the reporting itself changed. Before v2.1.248, Claude Code recorded a failed fetch of remote, server-managed settings only in the debug log, so an earlier failure would have gone unnoticed unless someone read that log. From v2.1.248 on, the failure surfaces as the "Remote managed settings failed to load" warning, which appears in interactive sessions and in Claude Desktop's Code tab. To find out what is failing now, read the cause in parentheses, and run `/status` or `claude doctor` for the full diagnostic.